A freelance wedding planner wants a small web app where couples can confirm guest numbers, with both the screens people see and the part that stores their answers. She has heard that Vercel makes an AI tool for building apps, and she would prefer a connector that comes from Vercel itself over one written by an outside developer.

The Claude marketplace carries a listing that fits. It appears under the short name "v0", with the tagline "Build Full-Stack Web Apps with AI". The product behind it is v0 MCP, which the listing identifies as Vercel's official MCP server for v0, the company's AI app builder. That official status settles her question about who stands behind it.

To use it, she finds the v0 listing at claude.com/marketplace/plugins/v0 and selects "Add to Claude", a link that opens in a new tab.